A code review service routes conversations between two models. Hard pull requests escalate from Claude Opus 5.5 to Claude Fable 5.2, and easy follow-ups drop back. The developer notices that the first reply after dropping back is slower and costs more.

The two directions behave differently because of thinking blocks, which hold a model's reasoning. Claude Fable 5.2 reads those from Claude Opus 5.5, so moving from `claude-opus-5-5` onto `claude-fable-5-2` preserves earlier reasoning.

Claude Opus 5.5 can't read Claude Fable 5.2's blocks. On that switch, the text and tool calls remain, while the API removes the thinking blocks before the model receives them. The request succeeds and the dropped blocks aren't billed. Later turns run without Claude Fable 5.2's reasoning, and higher cost and latency are expected on the first turn after the switch.